Two connections in an insurance-quote assistant's Go back end are still blocked from renewing tokens after a suspension ends. One record gives its reason as `invalid_grant`, the other as `lost`. The on-call engineer wants to know which to release.

In the token refresh pattern for Linked billing (Claude Platform OAuth, beta), a connection ties a customer's Claude organization to a user profile, and its hold flag means the refresh token might have been used. When a suspension ends, the flag is cleared only where the reason is `invalid_grant`. The `lost` record stays on hold, since sending a held refresh token again can end the customer's link.

Go and C# name the fields `OnHold` and `HoldReason`. TypeScript, Java and PHP use `onHold` and `holdReason`, and Python uses `on_hold` and `hold_reason`.